One sentence is all the space an agent gets to explain the mechanism behind an incident in the last line of its reply, in Anthropic's "Ship Your First Managed Agent" workshop. That line names the culprit first: the commit SHA when a deploy was responsible, or otherwise a component or upstream dependency such as `db-primary` or `stripe-api`. The template is "**Root cause:** `<sha>` — one sentence on the mechanism." It comes from the write-up rules of the `incident-triage-runbook` skill in the anthropics/cwc-workshops GitHub repository.